Go programs that authenticate to Claude on Amazon Bedrock's `bedrock-runtime` endpoint with a bearer token, rather than AWS credentials, can supply it through an AWS configuration struct. The struct is `aws.Config` from `github.com/aws/aws-sdk-go-v2/aws`, holding the region and a token provider. The Anthropic Go SDK's `github.com/anthropics/anthropic-sdk-go/bedrock` package supplies the remaining pieces: `NewStaticBearerTokenProvider` creates the provider and `WithConfig` applies the struct to the client.

```go
import (
	"github.com/anthropics/anthropic-sdk-go"
	"github.com/anthropics/anthropic-sdk-go/bedrock"
	"github.com/aws/aws-sdk-go-v2/aws"
)
// ...
	cfg := aws.Config{
		Region:                  "us-west-2",
		BearerAuthTokenProvider: bedrock.NewStaticBearerTokenProvider("your-bearer-token"),
	}
	client := anthropic.NewClient(bedrock.WithConfig(cfg))
```